**Answers from Claude Opus 5.5 are great but pricey. My plan is to drop a tier. Anything to try before migrating?**

Try a lower effort level on Claude Opus 5.5 first. Effort is a per-request setting that trades cost for intelligence, and when cost is too high but quality is fine, lowering it on the model you already use is the move that fits.

The reverse case has its own order. Should quality fall after you lower effort, restore it. If quality falls short on a model whose effort you never lowered, try the next tier up at its default effort; above Claude Opus 5.5, that is Claude Fable 5.2.